A principal can be allowed to have web identity tokens issued for Claude Platform on AWS without being allowed to request them for other purposes. Anthropic's example custom policy achieves this with two checks on a dedicated Allow statement whose resource is `"*"`. The call must arrive through the gateway, meaning `aws:CalledViaLast` equals `aws-external-anthropic.amazonaws.com`. The audience must be Anthropic's, meaning `sts:IdentityTokenAudience` matches `https://api.anthropic.com` or `https://platform.claude.com`. The action restricted this way is `sts:GetWebIdentityToken`. Its companion, `sts:TagGetWebIdentityToken`, sits in a different statement on `"*"` and carries no condition.